**Q: Isn't Haiku 4.5 still the newest Haiku I can get in Claude Code?**

No. Claude Code 2.1.293, released October 7, 2026, added Claude Haiku 5.5, whose model ID is `claude-haiku-5-5`. With that release it became the default Haiku model on the Anthropic API. Claude Haiku 5.5 came with 1M context, and its price was listed as $0.10/$0.50 per Mtok (million tokens). Long prompts cost more: for prompts over 100K, the listed price was $0.50/$2.50 per Mtok. Keep the 100K threshold in mind if you plan to use much of the 1M context. The change of default was announced for the Anthropic API specifically. `claude --version` shows whether you have 2.1.293 or later.